**Questions and answers on "Scaling Agentic Coding Across Your Organization"**

**Whose experience does this Anthropic guide draw on?**
Anthropic says that "Scaling Agentic Coding Across Your Organization" rests on insights from its Applied AI team together with lessons learned from its customers.

**Who is the intended reader?**
The guide is written for technical leaders. It treats them as the people who must work out how agentic coding tools move from a small group of early adopters to a whole engineering organization, and it calls this "a critical question."

**What does it offer that reader?**
It shares best practices for an organization-wide rollout of agentic coding tools. Claude Code is the example that it names for this category of tool.

**Why does the guide consider the question pressing?**
Anthropic's stated view is that the situation changed over the year leading up to the guide's writing. In that period, the guide says, tools like Claude Code became table stakes for engineers, which is to say something engineers are now expected to have. It calls the result a "new landscape" in which leaders face the problem of scale.

**Does that claim apply only to organizations of a certain size?**
No. The guide says that agentic coding tools served as a force multiplier for organizations of all sizes during that year.